**Who ends up reviewing Safety Cases when we offer Enterprise Frontier Safeguards on Amazon Bedrock? I thought that was always Anthropic.**

The reviewer is you, your end customer or Amazon. As an Enterprise Frontier Safeguards (EFS) platform, you decide for each eligible end customer who holds the S3 bucket and KMS key, and the holder also reviews Safety Cases.

- If the customer is eligible and you hold the bucket and key, their data is stored in your bucket and you review.
- If the customer is eligible and holds the bucket and key, the data is stored in their bucket and they review.
- If the customer is not eligible, the data is in Amazon's storage and Amazon reviews.

The choice is made per customer, so two eligible customers can have different arrangements.